**Side by side: two ways to provision an environment for Claude Managed Agents**

A Java team adopting Claude Managed Agents (beta) can create its agents and environments from files or from code.

| | Definition files | Java SDK calls |
|---|---|---|
| Tool | `ant apply` in the Anthropic CLI | `client.beta().environments().create`, `client.beta().agents().create` |
| Definitions kept in | Version-controlled files synced to the platform | Builder expressions in Java |
| Standing | Recommended | For cases where provisioning must be programmatic |

The recommendation follows a split of responsibilities. The control plane, meaning create and update operations, is assigned to the `ant` CLI. The data plane, meaning sessions started with a stored agent ID, is assigned to application code.

When the programmatic route is unavoidable, environment creation looks like this, with `client` being the SDK client and the parameter classes imported from `com.anthropic.models.beta.environments`:

```java
var environment = client.beta().environments().create(EnvironmentCreateParams.builder()
    .name("my-dev-env")
    .config(BetaCloudConfigParams.builder()
        .networking(BetaLimitedNetworkParams.builder()
            .allowPackageManagers(true)
            .allowMcpServers(true)
            .build())
        .build())
    .build());
System.out.println("Environment ID: " + environment.id()); // env_...
```

The cloud environment produced here has limited networking, configured by `BetaLimitedNetworkParams`. Within that limit, `.allowPackageManagers(true)` lets package managers through and `.allowMcpServers(true)` does the same for MCP servers. Calling `environment.id()` on the result returns an identifier whose prefix is `env_`.

Choosing code over files changes who issues the create call but leaves its placement fixed: in production it belongs in setup, away from the code path that handles requests.